**Does the team still need that suffix?**

Leila maintains onboarding notes for developers who use Claude Code through Google Cloud's Agent Platform. An old note tells everyone to add `[1m]` after the model name to fit more code into a session. The team has since moved to Opus 5.6, and she wants to know if the advice still matters.

For that model it doesn't. In Claude Code, the Fable models, Sonnet 5 and later, Haiku 5.5, and Opus 4.7 and later already run with the 1 million token context window by default, with no `[1m]` suffix. The default holds on Google Cloud's Agent Platform, and equally on Amazon Bedrock, Microsoft Foundry, and in Claude apps gateway sessions.

Leila can drop the instruction for Opus 5.6. It still applies to anyone on Opus 4.6 or Sonnet 4.6, which need the `[1m]` variant to reach 1M.